**Which arrangements a Claude Enterprise organization can see**

A Claude Enterprise organization that calls the Claude Compliance API's `GET /v1/compliance/organizations/{organization_id}/settings` gets five compliance-arrangement items reported for its organization type. US-only inference is one, customer-managed encryption keys (CMEK) another, and zero data retention for Claude Code a third. The remaining two concern HIPAA: the configuration for Claude Code and Cowork, and the unified HIPAA configuration, whose setting name is `hipaa_full_configuration_enabled`.